**Following one argument: how `city` gets from a schema to a tool call**

A single value, `city`, shows how a tool definition and Claude's call relate in the Claude Messages API.

The argument begins as a declaration. A request's `tools` array holds definitions, each with a `name`, a `description` and an `input_schema` that describes the arguments:

```json
{
  "name": "get_weather",
  "description": "Get the weather forecast for a city.",
  "input_schema": {
    "type": "object",
    "properties": { "city": { "type": "string" } },
    "required": ["city"]
  }
}
```

Here `city` is typed as a string and listed under `required`.

The user's message does not name a city as such: "What should I pack for Lands End today?" Claude supplies the value. In Anthropic's example, `claude-opus-5-6` responded with a `tool_use` block whose `name` selects the tool and whose `input` holds the arguments:

```json
{
  "type": "tool_use",
  "id": "toolu_01T1x1fJ34qAmk2tNTrN7Up6",
  "name": "get_weather",
  "input": { "city": "San Francisco" }
}
```

That value is what `claude-opus-5-6` produced in this one exchange. The tool loop with thinking is also listed for other models. The remaining Opus IDs are `claude-opus-5-5`, `claude-opus-5`, `claude-opus-4-8`, `claude-opus-4-7`, `claude-opus-4-6` and `claude-opus-4-5-20251101`. Haiku has `claude-haiku-5-5` and `claude-haiku-4-5-20251001`. Sonnet has `claude-sonnet-5-6`, `claude-sonnet-5-5`, `claude-sonnet-5` and `claude-sonnet-4-6`. Fable has `claude-fable-5-2`, `claude-fable-5-1` and `claude-fable-5`. Mythos has `claude-mythos-5-2`, `claude-mythos-5-1`, `claude-mythos-5` and `claude-mythos-preview`.